For 90 days, your own AWS account keeps a record of each occasion on which Anthropic took on one of your IAM roles, and you don't have to set anything up to get it. This applies when an Amazon S3 bucket serves as customer-owned storage for Enterprise Frontier Safeguards, which is in beta. Look in region `us-east-2`, and since the view covers only one region at once, switch to it if you're elsewhere. The place to open is AWS CloudTrail **Event history**.